During a change review, an integration engineer named Wei is asked to list every system that could break when the company's Claude Enterprise seats change from Standard and Premium to the new usage-based Claude Enterprise seat. He searches his team's connectors for anything that might depend on the words "Standard" or "Premium" and pauses at the one that talks to the Compliance API.

That connector can be marked as unaffected. The Compliance API makes no reference to seat types, and both Compliance API access and the organization's existing keys carry through the conversion unchanged. Wei's list should instead include the places where seat names do appear. Billing line items will show the new name, and if the organization uses SCIM provisioning with group mappings enabled, an admin should confirm after the conversion that group assignments reference the Claude Enterprise seat type.